**Three Mid-Pilot Obstacles Compared: Data, Integration and Scope**

Even well-designed AI pilots run into obstacles, according to Anthropic's Enterprise AI Transformation Guide, and anticipating them with prepared responses keeps minor issues from derailing valuable initiatives. The guide outlines four of the most prevalent: user resistance and adoption gaps, data quality and availability issues, integration complexity with legacy systems, and scope creep. The last three are compared here.

| Obstacle | How it appears | What the guide advises against | What the guide recommends |
|---|---|---|---|
| Data quality and availability | Often mid-pilot, when teams find that existing data isn't structured for AI applications | Pausing the pilot | Start with better-quality data subsets while improving broader data practices, or use AI to help clean and structure the problematic data |
| Integration with legacy systems | Complexity frequently exceeds initial estimates | Letting perfect integration block initial learning | Begin with manual handoffs between AI and existing systems if necessary, then automate connections as value is proven |
| Scope creep | Teams discover additional applications mid-implementation, which threatens the timeline | Expanding the current scope | Document new ideas in a "next phase" backlog |

The first two responses accept an imperfect starting arrangement so that the pilot keeps running: part of the data instead of all of it, or a manual step instead of an automated connection. The third handles a surplus of ideas. The guide says the backlog preserves the integrity of the pilot timeline while ensuring that good ideas aren't lost.